**Worked example: reading a Claude response that contains a progress update**

A coding agent on the Claude API uses a model that supports progress updates, such as Claude Opus 5.5, with thinking `display: "updates"` and the `thinking-display-updates-2026-08-18` beta. A progress update is a short note written before a tool call. The response content looks like this:

```json
{
  "content": [
    {
      "type": "thinking",
      "thinking": "",
      "signature": "EqMBCkYICxIM..."
    },
    {
      "type": "thinking",
      "thinking": "Tokens in auth.py last an hour. Checking whether session.py refreshes them.",
      "signature": "Es8CCkYICxIM..."
    },
    {
      "type": "tool_use",
      "id": "toolu_01A09q90qw90lq917835lq9",
      "name": "read_file",
      "input": { "path": "session.py" }
    }
  ]
}
```

The first block is reasoning, and its text is empty. The second is the update: a separate `thinking` block carrying a different signature. It follows the reasoning and sits directly ahead of the call it introduces, which may be a `tool_use` block, as here, or a `server_tool_use` block.

One update is the maximum for a single tool call, and the next call might have none, because the model is free to skip any of them. Interleaved thinking is not a prerequisite. Updates appear with it or without it, and both can occur in one response.

The two sentences about `auth.py` summarize the note the model wrote. Such summaries normally run a sentence or two, but layout code shouldn't rely on that. When the agent sends this block back in the next request, the model receives the full note. Billing follows the full note too: its whole length counts in `usage.output_tokens`, and none of it is included in `thinking_tokens`.